**Q: I'd like to script against the early output of the clinical-trial-protocol-skill. My understanding is that the first two steps save JSON. Can you confirm?**

Confirmed. In the clinical-trial-protocol-skill from the anthropics/life-sciences repository, Steps 0 and 1 write JSON waypoints, waypoints being the files that store the workflow's data between steps. The skill describes them as structured data for programmatic access, small in size (1-15KB), and easy to parse and reference. Two JSON files to look at are `waypoints/intervention_metadata.json`, which holds intervention information, status and initial context, and `waypoints/01_clinical_research_summary.json`, which holds similar trials, FDA guidance and recommendations. The protocol text written in Steps 2, 3 and 4 is saved as markdown.